**The `--cwd` flag for `claude agents`**

`--cwd` limits Claude Code's agent view (research preview) to one project. Without it, agent view shows every background session you have started in any project, no matter which directory you launched it from. With it, only sessions started under the given directory are listed:

```bash
claude agents --cwd ~/projects/my-app
```

A session that began under that directory and later moved into a worktree under `~/projects/my-app/.claude/worktrees/` stays in the filtered list.